# Worked Example: Joining a Meeting with Zoom Meeting SDK Client View

Client View is the full-page option of the Zoom Meeting SDK for Web. The quick start in the Zoom plugin's `zoom-meeting-sdk-web` skill reaches a meeting in five steps.

```javascript
import { ZoomMtg } from '@zoom/meetingsdk';

console.log('System requirements:', ZoomMtg.checkSystemRequirements());

ZoomMtg.preLoadWasm();
ZoomMtg.prepareWebSDK();

ZoomMtg.i18n.load('en-US');
ZoomMtg.i18n.onLoad(() => {
  ZoomMtg.init({
    leaveUrl: 'https://yoursite.com/meeting-ended',
    disableCORP: !window.crossOriginIsolated,
    patchJsMedia: true,
    leaveOnPageUnload: true,
    externalLinkPage: './external.html',
    success: () => {
      ZoomMtg.join({
        signature: signature,
        meetingNumber: '1234567890',
        userName: 'User Name',
        passWord: 'meeting-password',
        success: (res) => {
          ZoomMtg.getAttendeeslist({});
          ZoomMtg.getCurrentUser({
            success: (res) => console.log('Current user:', res.result.currentUser)
          });
        },
        error: (err) => {
          console.error('Join error:', err);
        }
      });
    },
    error: (err) => {
      console.error('Init error:', err);
    }
  });
});
```

The first step checks browser compatibility, and the second preloads WebAssembly for faster initialization. The third loads language files. That load must finish before initialization, which is why step four, `ZoomMtg.init()`, sits inside `ZoomMtg.i18n.onLoad()`.

Among the init options, `leaveUrl` is the address to redirect to after leaving. `disableCORP: !window.crossOriginIsolated` auto-detects SharedArrayBuffer, which HD video, gallery view and virtual backgrounds require. `patchJsMedia: true` applies media dependency fixes automatically, `leaveOnPageUnload: true` cleans up when the page unloads, and `externalLinkPage` names a page for external links.

Step five runs in the `success` callback of init. `ZoomMtg.join()` receives the `signature` from the auth endpoint, the `meetingNumber`, the `userName` and `passWord`, along with its own `success` and `error` callbacks. Once the join succeeds, `ZoomMtg.getAttendeeslist({})` and `ZoomMtg.getCurrentUser()` fetch meeting information, and the current user arrives at `res.result.currentUser`.